**Q: I counted fewer controls in the Security posture endpoint's response than on the claude.ai page. Should I file a bug?**

A lower count alone is not a sign of a bug. The Compliance API's Security posture results endpoint leaves some controls out of its response. It also omits some attestations, the statements that people record about how the organization stands on a control.

As a result, three views can disagree: the Security posture page in claude.ai Organization settings, the endpoint, and the Activity Feed, which logs attestation changes. A control on the page may be missing from the response, and so may an attestation that you see on the page or in the feed. Write reconciliation code that tolerates these gaps and doesn't require an exact match.